`02-breakouts/_shared/subagent_library.py` is the shared sub-agent library in Anthropic's Agent SDK workshop repository, anthropics/agent-sdk-workshop. A sub-agent is a specialist agent to which the main agent delegates work. This Python file comes with six existing specialists. When none of those six covers what you need, you open this file and add your own sub-agent to it.